**Named error subclasses in the Anthropic Python SDK**

`WorkloadIdentityError` is the example that the CLAUDE.md contributor guide of anthropics/anthropic-sdk-python gives for the rule that a family of errors gets its own subclass. The guide adds a rule for repeated errors: an error raised from more than one place gets a named subclass, one per failure, and for tools that subclass derives from `ToolError`. Contributors should not pair a message-format constant with a `make_error()` helper. A message that is used once can stay inline where it is raised.